Connectors, the direct integrations with tools such as Gmail or Slack, are the fastest and most reliable path in Claude Cowork. Claude typically prioritizes the fastest method available. Pulling messages through a Slack connection takes seconds. Navigating Slack on the screen with computer use, the beta feature (Pro, Max, and Ultra plans, Claude Desktop for macOS and Windows) in which Claude clicks and types in apps, takes much longer and is more error-prone.